Workloads on AWS, Google Cloud, Kubernetes, or GitHub Actions can get a signed token from the platform that identifies them, often called an OIDC token. Issuing that token is what qualifies each of the four as an identity provider. Having an identity provider is in turn a requirement for calling the Claude API with short-lived tokens through Workload Identity Federation (WIF).